A hostname allowed by a domain entry can remain blocked for Claude in Slack because the bundle holding the entry doesn't reach the conversation. Two situations cause this in Claude Tag. The request may have come from a DM, where a bundle added to a channel has no effect. Or the bundle may not cover the channel: it has to name the channel, the channel's workspace, a matching channel group, or **Slack**. Those scopes appear in the bundle's **Where it applies** list.